**Meeting-report summaries with borrowed sentences**

A tool condenses long committee reports, and a reviewer notices whole sentences copied from the originals with no quotation marks. When summarizing documents, Claude Fable 5.1 does this more readily than Claude Fable 5. The remedy is to show the model one correct case from start to finish in the system prompt. The request goes in `<user>` tags, a properly paraphrased answer goes in `<response>` tags, and the reason the answer is right goes in `<rationale>` tags. All three sit inside a single `<example>` element.